**Q: OK, my Zoom Video SDK frame callback is firing and I have a `YUVRawDataI420*`. What do I pull out of it, and then what?**

Inside `onRawDataFrameReceived`, the callback that receives each raw YUV420 frame, read the size with `GetStreamWidth()` and `GetStreamHeight()`. Then fetch the brightness plane with `GetYBuffer()` and the two color planes with `GetUBuffer()` and `GetVBuffer()`. The Zoom plugin's Linux Video SDK guide, in Anthropic's knowledge-work-plugins repository, next converts the frame to RGB and renders it with Qt, GTK, SDL or OpenGL:

```cpp
int width = data->GetStreamWidth();
int height = data->GetStreamHeight();

char* yBuffer = data->GetYBuffer();
char* uBuffer = data->GetUBuffer();
char* vBuffer = data->GetVBuffer();

// Convert YUV to RGB
unsigned char* rgbBuffer = ConvertYUVToRGB(yBuffer, uBuffer, vBuffer, width, height);

// Render with Qt/GTK/SDL/OpenGL
RenderFrame(rgbBuffer, width, height);
```

Both of those last steps fall to the application, because Linux has no built-in rendering.